**Q: New to marketing here. Which parts of Anthropic's Marketing plugin deal with things like writing headlines and splitting up a campaign budget?**

Those topics sit in two of the plugin's five skills. Headlines fall under `content-creation`, which covers content type templates, writing best practices by channel, SEO fundamentals, headline formulas and CTA guidance (CTA stands for call to action).

Budgets fall under `campaign-planning`, which covers campaign frameworks, channel selection, content calendar creation, budget allocation and success metrics.

Both skills ship with the Marketing plugin in Anthropic's GitHub repository anthropics/knowledge-work-plugins.